Parents message a music school's scheduling bot to move a lesson, and the bot, which runs on the Claude API, keeps cancelling the lesson instead. Both functions are described as "updates a student's lesson." A third function, for instrument rentals, has never fired once.

With Claude API tool use, calling one tool when another was wanted is most likely a description problem. Rewrite each description so it explains WHEN to use the tool and not only WHAT it does. For example, one tool is for a family that wants a different time slot, and the other is for a family that wants no lesson at all. For the rental function, scan the full tool list for a second tool with the same name, since a name collision is a likely cause. An overly generic schema is the other likely cause, and `input_examples` addresses it.